A hobbyist maintains a Claude Code mod that listens to the `ui.offer` event and reacts to toasts, the brief pop-up notices. After updating, her handler began firing at moments when no toast appeared. Separately, a user of her mod had asked for a way to skip suggested prompts.

One change explains the first and enables the second. Claude Code 2.1.348 (December 15, 2026) changed `ui.offer` to also fire before a prompt suggestion is generated, so that a mod can decline it.

To restore her toast handler's old scope, she matches on the place:

```
place: "toast"
```

With that match, the handler hears only toasts. For the user's request, she can listen to `ui.offer` without that match and decline the prompt suggestion before it is generated.